Finding the right deletion guidance for a Free, Pro or Max account

A person who uses Claude Code through a Claude Pro account and wants to learn about deleting their data should not look to the Team and Enterprise deletion guidance, because it covers commercial products. The same holds for Free and Max accounts, including when they use Claude Code. Anthropic counts these among its consumer products and addresses them in a different article.